**Briefing: Claude's Plugins page**

*What changed.* Anthropic's Claude changelog, in an entry titled "Plugins, skills, and connectors move to one Plugins page," announced a reorganization of how these items are presented in Claude. Three separate tabs, named Skills, Connectors, and Plugins, were replaced by a single Plugins page. Plugins, skills, and connectors are now all found on that one page instead of being divided across three tabs.

*Where it sits in the interface.* The change also renamed an item in Claude's sidebar. The entry that had been called Customize became Plugins when the single page was introduced. Someone who remembers the Customize label will find the word Plugins in the sidebar instead.

*Who has it.* The Plugins page is available on four Claude plans: Free, Pro, Max, and Ultra.

*What happened to existing installations.* According to the changelog, the move left a user's existing setup in place. Its wording on the point is short: "What you've already installed stays installed." Whatever a person had installed while Skills, Connectors, and Plugins were separate tabs remained installed once the single Plugins page took their place.

*Summary for a person on one of the four plans.* The sidebar reads Plugins where it once read Customize, one page stands where three tabs stood, and earlier installations carried over.